# Decision guide: which webhook TTL should an MCP events server grant?

This guide is for authors of MCP servers that implement webhook delivery from SEP-3415 (Events Extension, created 2026-10-05, status Final; check the current specification for later changes). A webhook subscription lives under a TTL, a lifetime that the client refreshes.

**Why the choice matters only for webhooks.** Push delivery (`events/stream`) is scoped to its connection, and poll (`events/poll`) to a single request. Webhook durability is tied to whatever TTL the server grants.

| The server wants | It grants | Consequence |
| - | - | - |
| Soft, in-memory state | Short TTLs | A crash never orphans a client, and a client that disappears never leaks resources |
| To honor long-lived subscribers | Long TTLs | Subscriptions have to be persisted for the granted lifetime |
| To accept `ttlMs: null` | No expiry | Durable state, failure-based collection, and no expectation that an unsubscribe will ever arrive |

**Limits on the grant.** The client suggests a TTL, and the server's answer is the one that counts. The grant SHOULD be no longer than the suggestion, so that the server does not keep delivering after the lifetime the client expects. One exception applies: a suggestion below the server's minimum may be raised to that minimum, which shields the server from refresh storms. A request for `ttlMs: null` may be granted as no expiry, and a server that does so accepts the obligations in the last table row.

**What the server is not.** It is not the system of record. The canonical subscription list sits with the client, which restores server state by subscribing again. The trade-off is that no server-side "list all subscriptions" exists without enumerating per principal.